Share of voice, sentiment, reach and discussion volume are the four measures that a user can have analyzed across several brands, with no manual report building, by asking Claude "Compare my brand with competitors." That capability is claimed in the Claude marketplace listing for the Brand24 app, a social listening app that gives Claude access to the user's Brand24 data in conversation.